A customer service coordinator is reviewing a draft quote with two footnotes. One says where the parts will be delivered; the other explains why a standard markup was chosen. She needs to decide which the customer should read.

The Claude for Manufacturing plugin separates the two kinds of assumption in outbound documents. An assumption the recipient needs stays in, for example "priced for delivery to your Fairview dock". An assumption that reveals pricing policy moves out to the internal cost sheet, for example "no customer was named, so the default margin applies". The plugin's reasoning is that on the internal sheet the policy note is just as useful to the estimator and tells the customer nothing. Her delivery footnote stays in the sendable quote, and the markup footnote goes to the internal sheet.